**The Runs on menu and Worktree**

The **Runs on** menu is where you turn on **Worktree** when the Claude Desktop Code tab shows its prompt box in the middle of the window. **Worktree**, which runs the session in an isolated Git worktree, is at the bottom of that menu. A saved local or SSH environment can hide the menu; then you set **Worktree** as that environment's default. When several folders are involved, select **Branch** in **Runs on**, pick the folder to isolate, and turn on **Worktree** at the bottom of its branch list.